**`"action": "accept"` in a Claude Code Elicitation hook**

In the output of a Claude Code Elicitation hook (the hook that runs when an MCP server requests user input mid-task), `"action": "accept"` answers the request for the user. The form field values go in `content`, and the MCP server receives `accept` together with that `content`. Each key in `content` is a property name from the request's `requested_schema`. This output answers a form whose schema has a `username` property:

```json
{
  "hookSpecificOutput": {
    "hookEventName": "Elicitation",
    "action": "accept",
    "content": {
      "username": "alice"
    }
  }
}
```